# Reading PR Steward messages: change a setting, wait, or stop it

PR Steward, the Claude Code feature that watches GitHub pull requests, reports problems in more than one place. Comments on a pull request explain why it didn't start, stopped, or paused. Other messages appear in Claude's own interface, and three of those show how much the right response varies.

Some messages point to an organization setting. During setup, the **Claude Ship** admin page may state **The GitHub connector is not enabled for your organization.** The fix is to visit **Organization settings > Connectors** (https://claude.ai/admin-settings/connectors) and switch the connector on.

Other messages describe a passing condition. The same page can show `PR Steward can't be enabled right now: billing setup is temporarily unavailable`, and the response is simply another attempt a few minutes later. This differs from a pull request comment that begins `PR Steward hasn't started: billing for PR Steward isn't set up`, which requires action from an Owner or Claude Ship admin.

A third kind reports a conflict between features. Auto-fix is an option on a Claude Code cloud session. When a developer asks to auto-fix a pull request that PR Steward is watching, the request fails, and at claude.ai/code the wording is `PR Steward is already watching this PR.` Resolving it falls to the developer. They set their own PR Steward option to **Off**, which applies to their later pull requests in every repository. That setting alone doesn't free the pull request in question, so they must also stop PR Steward on it before using auto-fix there.